Redeclaring and restarting are the two steps that bring a changed MCP server back in line with Claude Managed Agents (beta) when a self-hosted sandbox worker serves that server's tools as custom tools. First, declare the tools again, either on the agent or on an idle session by updating the agent configuration. Second, restart the worker, because it reads the server's tool list only at startup. The session route requires the session to be idle.